After starting with `messages.create(stream=True)`, a Python developer may discover that the program needs more than raw events: a simple feed of text pieces, or the complete Claude API message once streaming ends. The low-level form of the Anthropic Python SDK supplies just the raw event iterator. Switching to the `messages.stream()` helper solves this, since its stream exposes `text_stream` for the text pieces and `get_final_message()` for the accumulated message.

```python
with client.messages.stream(
    model="claude-opus-5-6",
    max_tokens=64000,
    messages=[{"role": "user", "content": "Plan a picnic menu"}]
) as stream:
    for piece in stream.text_stream:
        print(piece, end="", flush=True)
    whole_message = stream.get_final_message()
```